The build of a wedding-speech generator in Go has just broken. Its author reads Claude's reply as it arrives and guessed that one call at the end would hand over the finished speech for saving, but the compiler rejects the method as undefined.

The guess was `stream.GetFinalMessage()`. In the Claude API Go SDK, the stream returned by `client.Messages.NewStreaming` has no such method. A complete message has to be built by accumulation, which means feeding every event into an `anthropic.Message` through `message.Accumulate`:

```go
stream := client.Messages.NewStreaming(ctx, params)
defer stream.Close()
message := anthropic.Message{}
for stream.Next() {
    if err := message.Accumulate(stream.Current()); err != nil { log.Fatal(err) }
}
if err := stream.Err(); err != nil { log.Fatal(err) }
```

Once the loop and the error check have passed, the full speech is in `message.Content`, ready for the app to save.